A brewery's keg-tracking app hands slow lookups to a background job. The job saves the conversation and the query result, discards the rest of Claude's response, and then finds that the API refuses its follow-up.

The discarded piece is the container ID. In programmatic tool calling, Claude Opus 5.6 writes code that calls your tools from a code execution container (`code_execution_20260120` or later). The paused response includes a `container` object with an `id`, and the Claude API rejects any continuation that has pending programmatic calls without that ID. Store it with the job and send it back. In the Python SDK:

```python
response = client.messages.create(
    model="claude-opus-5-6",
    max_tokens=4096,
    container="container_xyz789",
    messages=messages,  # full history plus tool_result
    tools=tools,        # same array as the original request
)
```

The job should finish promptly, because a pending call times out after about 4 minutes.